**We use Claude Code's auto mode through a third-party provider. If I type new instructions while a subagent is already working, does the safety check on that subagent know about them?**

It does in one defined case, as of Claude Code 2.1.359 (January 5, 2027). Auto mode runs a safety check on a subagent's actions. That release improved the check on third-party providers: when Claude sends a message to a subagent that is still running, the check of that subagent's actions also reads what you typed since the subagent started.

The release note set two conditions for this change. It covered auto mode on third-party providers, and it applied when Claude messages the running subagent.